Mei is writing a parser for the customer records that her scheduling startup registers with Anthropic. She has wrapped every property in an existence check, and a colleague assumes that the country coming back has been confirmed by Anthropic.

Neither is right for `external_user_details`, an object on the `BetaUserProfile` that the Claude API's beta `POST /v1/user_profiles` returns. It holds details about the entity as the platform states them, and Anthropic does not verify them. All seven fields are always present: `account_status`, `country`, `email_hash`, `entity_type`, `name_hash`, `onboarded_at` and `reference_id`. Each reads `null` until the platform supplies a value, so Mei should test for `null`, not for a missing key.

The object as a whole is absent under the legacy `user-profiles-2026-03-24` and `user-profiles-2026-08-18` beta headers.